Access Transparency's transparency log is a cryptographically signed Merkle tree that Anthropic maintains separately for each organization once Access Transparency is enabled. Its entries are the organization's `anthropic_access` and `cmek_preserve` events, and it only accepts appends. With it, an eligible Claude Platform customer can verify cryptographically that an event was neither removed nor altered after being committed to the log. The feature is in beta and is read through the Compliance API, so its endpoints and response shapes can change.